**Q: Hi! Claude Code on my Windows laptop was editing a file for me and stopped with `EBUSY: Windows couldn't save the file`. I do have lots of windows up, if that matters. What do I do?**

It may well matter. Recovery takes two steps:

1. Close any program that has that file open.
2. Ask Claude to edit the file again.

Keep that order, so the file is no longer held open when Claude Code retries the save. The second step is needed because the message reports that Windows didn't save the file, which means the edit has to be made again.